**Can our incident auto-close when Anthropic sends `external_storage.recovered`? Also, someone added a lifecycle rule to the bucket yesterday, but that's harmless, right?**

Neither assumption is safe. With organization webhooks (beta, Claude API), `external_storage.recovered` might never arrive, so don't wait on it. Read `status.healthy` from `GET /v1/organizations/external_storage/{external_storage_id}` instead, sending `anthropic-beta: efs-2026-10-01`. Expect that field usually to remain `false` until Anthropic's next daily check passes, even after you've fixed the problem.

The lifecycle rule is a real suspect. A customer-owned storage bucket can fail the check while writes still succeed, because a changed setting such as an added lifecycle rule also fails it. When objects keep arriving but the bucket is marked unhealthy, review recent setting changes.